**Worked example: a second MCP tunnel release for another workspace**

A company already runs one MCP tunnel (Claude Platform research preview) from Anthropic's Helm chart with programmatic access, where the chart's setup component authenticates through a Workload Identity Federation rule. A second team wants a release named `analytics` for a tunnel in a workspace that is not the organization's default. Four details need attention.

**1. ServiceAccount name.** For release `mcp-tunnel` in namespace `mcp-tunnel`, the setup component runs as `mcp-tunnel-setup`, which gives the subject `system:serviceaccount:mcp-tunnel:mcp-tunnel-setup`. Names follow Helm's `fullname` convention, so the team looks up the new one before creating its rule:

```bash
helm template analytics \
  oci://us-docker.pkg.dev/anthropic-public-registry/charts/mcp-tunnel \
  --version 2.1.0 -f values.yaml | grep -A2 'kind: ServiceAccount'
```

**2. Audience.** The Claude Console form proposes `https://api.anthropic.com`. The team replaces it with `api.anthropic.com`, the chart's schemeless default, because any byte of difference makes authentication fail. Setting `api.wif.audience` to `https://api.anthropic.com` in `values.yaml` would have been the other valid fix.

**3. Membership.** The Tunnels API checks the workspace memberships of the rule's service account. Since this tunnel is in a non-default workspace, the team adds that service account to it.

**4. Values.** With membership in place, `workspaceId` joins the two keys that identify the rule and the organization:

```yaml
api:
  wif:
    federationRuleId: "fdrl_..."
    organizationId: "00000000-0000-0000-0000-000000000000"
    workspaceId: "wrkspc_..."
```

Here `federationRuleId` holds the new rule's ID, and the all-zero UUID stands in for the organization's actual ID.